**The Delete app button after an operator is archived**

**Delete app** is a button that the Claude Console displays on a Linked billing app whose operator service account has been archived, alongside a message that the service account no longer exists. Deleting the app isn't necessary. The operator is the account that bills linked customers, so until the app has a new one, nothing can bill as the app and `auth.claude.com` refuses every code exchange. Linked billing is a beta feature of Claude Platform OAuth.